# Anatomy of a response handler for Claude Fable 5.2

A Messages API client that moves to Claude Fable 5.2 should inspect more than the generated text. Three outcomes deserve their own branch.

## A refusal

Test for `stop_reason: "refusal"`, then read `stop_details.category` to learn the refusal category. You can also consider `fallbacks: "default"`, which is in beta on the Claude API and on Claude Models on Google Cloud (Anthropic managed).

## A prefix mismatch

Claude Fable 5.2 ties each `thinking` block to the `system` prompt, `tools` and messages ahead of it. How a mismatch reaches your handler depends on `prefix_mismatch_behavior`:

- With `"error"`, the default, the request gets a 400 error. Count these, and don't retry the same body, because that won't clear the error.
- With `"drop_block"`, which needs the `thinking-binding-controls-2026-08-01` beta header, the affected blocks are dropped and the request continues. Monitor the entries in `input_transformations`.

The second mode doubles as a pre-launch test for code that builds its own `messages` array. Run one session against `claude-fable-5-2`, record `input_transformations`, and repair the cause of every `prefix_binding_mismatch` entry. In production, treat that mode as temporary, since dropped blocks can push output tokens up.

## Reasoning that didn't travel

A conversation can lose Claude Fable 5.2's thinking blocks for reasons other than an edit. When a router or fallback hands it to Claude Fable 5, that model runs without them and the request succeeds; with the same beta header, `input_transformations` lists each dropped block with `reason: "model_binding_mismatch"`. The API also drops the blocks when a stored conversation is replayed through another account. Sending the replay through the account that produced it, or a linked account, prevents that loss.